**An equation shows up as LaTeX code in Claude Code for VS Code**

Sometimes a response in the Claude Code VS Code extension displays text like `\frac{a}{b}`, which is LaTeX code, where you expected a rendered equation. Two steps address it. Confirm that your installed extension version is at least 2.1.301. Then tell Claude to resend only that formula, with nothing else around it, written as a `$$` block.